A register, as Kristy Crabtree of the International Rescue Committee (IRC) described it to Anthropic, is a paper notebook holding aggregate numbers from a health facility. An entry might read: "We served four children in the zero-to-two age group with malnutrition treatment." She said a lot of data often goes into registers because of electricity issues, connectivity issues and lack of resourcing, especially in sub-Saharan Africa. IRC staff visit the facility and transfer the information to Excel manually, and they lack time to develop unique visualizations for each site on a recurring basis.